An online furniture retailer exposes its inventory system to Claude, and the on-call developer takes a screenshot of the admin page each Monday to see what changed. She wants a pager notification in its place.

For a Claude Enterprise MCP tunnel, the link from Claude to MCP servers in a private network, the Compliance API reports these changes as activities when it is turned on. She should alert on five names:

| Activity | Meaning |
| --- | --- |
| `tunnel_certificate_added` | A certificate authority (CA) was added |
| `tunnel_certificate_revoked` | A CA was revoked |
| `tunnel_token_minted` | A connect or setup token was created |
| `tunnel_token_revoked` | A connect or setup token was revoked |
| `tunnel_archived` | A tunnel was archived |

An unexpected new CA deserves attention, since it stays trusted until an Owner revokes it. The alerts supplement a scheduled check of the tunnel's CAs and do not replace it.